A grant-writing agent for small nonprofits gathers background, outlines and drafts. To control spending, its developer wrote a counter that kills the run at a fixed point. Too often the cut lands after thorough background work and before any draft exists, because Claude never knew a limit was coming.

Task budgets in the Claude API fit this problem: the model sees the budget and paces its work to it, unlike a hidden external cutoff. Four details need checking at `https://platform.claude.com/docs/en/build-with-claude/task-budgets.md` before the counter is replaced. The feature has a list of supported models and uses a beta header. The page defines what a task budget counts, which may not match what the home-made counter measured. It also describes what happens when the budget runs out, which the agent's code has to account for.